**Q: We provision everything by script. Which API call creates a Managed Agents webhook endpoint, and which one rotates its secret?**

Neither call exists yet. Managed Agents webhooks, through which Anthropic POSTs resource state changes to your HTTPS endpoint, have no programmatic endpoint-management API. Registration happens only in the Console, under **Manage -> Webhooks**, where you set the URL and choose the event types. Rotation of the signing secret, the `whsec_`-prefixed value used to verify deliveries, is supported from that same Console page.

For a scripted setup, plan on a manual Console step for each endpoint. Save the signing secret during that step, since it is shown once at creation, and supply it to your handler through the `ANTHROPIC_WEBHOOK_SIGNING_KEY` environment variable.